A developer running a Model Context Protocol server locally over STDIO cannot attach it directly to a Claude Messages API request. The direct connection needs a server that is publicly reachable through HTTP, and either SSE or Streamable HTTP will do as its transport. That requirement on exposure and transport is a limitation of Claude Platform's beta MCP connector.